**Pre-launch checklist for a Claude Messages API integration (Python SDK)**

Confirm each item before shipping code that acts on `stop_reason`, the response field that states why Claude stopped generating.

- [ ] **Tool handling uses the simplest option that fits.** The SDK tool runner suits most use cases. It executes tools automatically and takes over the `tool_use` loop, result formatting and retries, with much less code than a hand-written loop.
- [ ] **Async tools have their own loop.** The tool runner does not support them. Neither does a basic manual loop, which quits at the first `stop_reason` other than `tool_use`, while an async tool call may still be running.
- [ ] **Streaming code reads the right event.** Inside `with client.messages.stream(...) as stream:`, the handler iterates `for event in stream`, checks `event.type == "message_delta"`, reads `event.delta.stop_reason`, and uses it only when it is set. `message_start` has `null`, and other events don't provide the field.
- [ ] **Answers cut off at `max_tokens` can be completed.** The code keeps the text gathered so far in `full_response` and sends a new request with these messages:

```python
messages = [
    {"role": "user", "content": prompt},
    {"role": "assistant", "content": full_response},
    {"role": "user", "content": "Please continue from where you left off."},
]
```

- [ ] **That continuation is never combined with Resumable Messages.** When a request enables this beta feature, the response's `content` excludes the incomplete block, so the three-message pattern can drop text. Those requests resume the turn with the Resumable Messages procedure.